Controllers for meeting lifecycle and services, and controllers for audio, video and share, are two of the areas worth knowing in the Zoom Meeting SDK for Android. Interfaces for breakout rooms and webinars, interfaces for AI Companion / smart summary, and raw data helpers and delegates complete the set. This grouping into five notable API surface areas comes from the Android Reference Map in the Zoom plugin, a partner-built Claude plugin for planning, building and debugging Zoom integrations, kept in anthropics/knowledge-work-plugins on GitHub.